A survey-analysis tool written in Ruby gives each Claude request 20 seconds. Small surveys finish cleanly. When a survey with thousands of free-text answers fans out over hundreds of threads sharing one client, `Anthropic::Errors::APITimeoutError` starts to appear.

```ruby
anthropic = Anthropic::Client.new(timeout: 20)
```

One cause to check is queueing inside the Anthropic Ruby SDK. Each `Anthropic::Client` has an HTTP connection pool, 99 connections by default. Once every available connection is checked out, a further request waits for one to become free, and the wait counts toward that request's timeout. A call that queues for 15 seconds has used most of its 20 before it gets a connection.

The developer can run fewer requests at once or allow a longer `timeout`, on the client or per call with `request_options: {timeout: ...}`. Requests that time out are retried by default.